# Briefing: Zoom Webinar Scopes That Break the Three-Variant Pattern

**Background.** The granular OAuth scopes reference in the Zoom plugin (Anthropic's knowledge-work-plugins repository) lists the permission strings, or scopes, that go with each Zoom webinar API endpoint. They are written `webinar:<action>:<resource>`, with `read`, `write`, `update` or `delete` as the action. For most endpoints three forms are given: a base scope, an `:admin` form and a `:master` form. The endpoints below depart from that.

**Polls.** Creating (`webinar:write:poll`), getting (`webinar:read:poll`), updating (`webinar:update:poll`) and listing (`webinar:read:list_polls`) polls all come in three forms. "List past webinar poll results" has only `webinar:read:list_past_polls` and `webinar:read:list_past_polls:admin`.

**Live streaming.** The scopes `webinar:read:livestream`, for getting live stream details, and `webinar:update:livestream`, for updating a live stream, both have `:admin` and `:master` forms. The join token for live streaming is listed under `webinar:read:live_streaming_token` or its `:admin` variant, and no `:master` entry is given.

**Local recording.** A webinar's join token for local recording is paired with `webinar:read:local_recording_token` or `webinar:read:local_recording_token:admin`. The reference shows no `:master` form.

**Local archiving.** "Get a webinar's archive token for local archiving" has one listed scope, `webinar:read:local_archiving_token:admin`. Neither a base scope nor a `:master` scope appears for it.

**SIP dialing.** "Get a webinar SIP URI with passcode" differs in two ways. Its name begins with "Get", yet the action in its scope is `write`: the reference gives `webinar:write:sip_dialing` or `webinar:write:sip_dialing:admin`. It also lacks a `:master` variant.